**Decision guide: how should a participant get into a Zoom meeting?**

The REST API skill of the Zoom plugin, a partner-built Claude plugin in Anthropic's knowledge-work-plugins repository, separates several ways of getting into a Zoom meeting. The choice depends on the end goal. One option is ruled out first: the skill states that the Zoom REST API does not "join" a meeting as a client.

**If people will join with Zoom clients or web join links,** give them the `join_url`. This link is typically returned when the meeting is created through the REST API, and participants are its intended users.

**If the goal is an embedded or automated participant,** the skill says there are typically two directions to consider:

- The Meeting SDK, which covers embed, join and start flows.
- Bot-style patterns, meaning the Linux Meeting SDK, or RTMS when the need is media access.

**If the Meeting SDK is the choice,** prepare the inputs that such integrations generally use. These are the `meetingNumber` (the meeting id), a Meeting SDK signature that is generated server-side, a `role` value, and the passcode when the meeting requires one.

**If a `join_url` is already in hand and the plan is to use the Meeting SDK,** set the link aside. According to the skill, a `join_url` is usually not what gets fed into the Meeting SDK. The meeting number together with the SDK signature is used in its place, while the link keeps its purpose for participants on Zoom clients and web join links.